Fixed per-model prompts and tool sets are unsafe for certain model pairs under preserved thinking on the Claude API. The prefix check, which tests that the conversation before a thinking block is unchanged, fails whenever a model that runs it reads blocks from another model that also runs it and the two were given different text. Such a pair has to receive the same `system` and `tools`. A model outside any such pair may keep a prompt and tool set of its own, on the condition that they stay unchanged across that model's turns.